**Q: Do I need an account for Tracy AI Interviewer? And what can it touch?**

Yes, a Tracy AI Interviewer account is required to use Qode's Tracy AI Interviewer plugin for Claude. Getting one takes no separate step beforehand, because signing in from Claude for the first time creates the account for you. As for its reach, the Claude marketplace listing states that Tracy AI Interviewer reads and changes only your own interviews, so both its viewing and its editing are limited to interviews that belong to you.